From a terminal, you can check one API key in your Anthropic organization with a single command. Store the key's ID in the shell variable `API_KEY_ID` and an Admin API key in `ANTHROPIC_API_KEY`, then run:

```bash
curl https://api.anthropic.com/v1/organizations/api_keys/$API_KEY_ID -H 'anthropic-version: 2026-10-21' -H "Authorization: Bearer $ANTHROPIC_API_KEY"
```

Authentication travels as `Authorization: Bearer` followed by the Admin API key. This command sends a GET request to the Admin API's Retrieve API Key endpoint, `/v1/organizations/api_keys/{api_key_id}`.